A request form at Olu's university collects the workspace and channel IDs that Slack displays, and his provisioning script must turn them into the identifier Anthropic uses for that channel before it can give Claude any tools there.

The Claude Tag API, in beta for organizations on a Claude Enterprise plan, has a lookup for this. He passes Slack's IDs as the query parameters `slack_workspace_id` and `slack_channel_id`, using a key with the `read:claude_tag` scope:

```bash
curl \
  "https://api.anthropic.com/v1/organizations/claude_tag/slack_channels?slack_workspace_id=T01ABCD2EFG&slack_channel_id=C05HJKL6MNP" \
  -H "x-api-key: $ANTHROPIC_API_KEY" \
  -H "anthropic-version: 2026-10-21" \
  -H "anthropic-beta: experimental-claude-tag-2026-10-21"
```

The channel's Claude Tag `id` is in the response's `data`, and it is the value used to attach a bundle, the package of credentials and domain entries for Claude. If `data` is empty, the channel has to be set up first, so his script should stop there rather than try to attach.